Tomasz and his sister share the job of planning their parents' anniversary trip. He already texts his Claude Code assistant from his phone, and now he wants her texts to get through as well, along with those of a cousin who messages from an email address.

The iMessage plugin for Claude Code, in the anthropics/claude-plugins-official repository, handles this through the top-level `allowFrom` key in `~/.claude/channels/imessage/access.json`. It is an array of handle addresses allowed to reach the assistant. A handle address is how iMessage identifies a sender: a phone number in `+country` format or an Apple ID email.

```jsonc
"allowFrom": ["+15551234567", "friend@icloud.com"],
```

Phone numbers keep the `+` and have no spaces or dashes. Tomasz can add entries with commands:

```
/imessage:access allow +15551234567
/imessage:access allow friend@icloud.com
```